# Troubleshooting: configured text does not appear in Claude Desktop on 3P

These entries cover appearance keys of Claude Desktop on 3P (third-party mode).

**The banner is missing.** The `banner` key (since 1.7196.0) draws a persistent banner across the top of the window after sign-in. Check `enabled`: if it is false or unset, every other banner field is ignored.

**Nobody sees the announcement.** Invalid or over-long text in `organizationAnnouncement` shows nothing, and the log gives the reason. Both `title` (one plain-text line, up to 80 characters) and `body` (up to 1,000 characters) are required. The body's Markdown covers paragraphs, bold, lists and `[words](address)` links with an `http` or `https` address. Other markup shows as plain text or is left out.

**An edited announcement does not come back.** With `id` set, people who closed the message see it again only when `id` changes. Edits to `title` or `body` bring it back only when there is no `id`.

**The status line never runs.** Look first at how `sessionStatusLine` was delivered. A value from a bootstrap server applies only after the user approves it, unless machine-scoped device management set that server's address; `trustBootstrapDelivery` overrides that default. Values from an MDM profile, the local configuration file or the Enterprise Admin Console need no approval. Next check `command`, the full local path to a file that users must not be able to change. On macOS and Linux, root must own the program or executable `#!` script and every parent folder, none may be writable by group or others, and `/home`, `/net` and `/Volumes` are excluded. Windows accepts `.exe`, `.ps1`, `.cmd` or `.bat` under a Program Files folder on the Windows drive. The log explains a refusal.

**The status line is incomplete.** Only the first non-empty line shows, up to 200 characters, colored by ANSI codes 31 to 36 and 91 to 96. Past 10 seconds or 64 KiB of output, Claude stops the program.